**Is it right that Anthropic treats computer use as riskier than an ordinary chat or API call?**

It treats the risks as different in kind, and flags them prominently. The README of the Anthropic Computer Use Demo, in the anthropics/claude-quickstarts repository, carries a caution that computer use is a beta feature and that it "poses unique risks that are distinct from standard API features or chat interfaces." It adds that the risks are heightened when computer use interacts with the internet. A separate notice concerns stability: the Beta API used in the reference implementation is subject to change, and the README directs developers to the API release notes at https://docs.claude.com/en/release-notes/api for the most up-to-date information.